**Longer cache duration always means meaningfully more hits on the Claude API, right? I was going to write it up as a big saving.**

Not necessarily; your traffic pattern decides, and request timestamps can show it. Simulate a TTL walk: sort the timestamps and count a hit whenever the gap to the previous request is within the cache's time to live, since reads refresh the entry. Do this once for every prompt-cache TTL the platform offers. The difference in hit rate between the durations is the ceiling of the longer-TTL lever on your real traffic. If nearly all your gaps already fit inside the shorter TTL, both runs give similar rates and the lever is small. Present the difference as an upper bound, not as a promised saving.